**Q: What are the browser steps for setting up a DocuSign offer in job-post-builder?**

Phase 6 of the worked example for job-post-builder, a skill in Anthropic's Small Business plugin, lays out the expected flow. Claude navigates to `https://app.docusign.com`, confirms the login state, clicks "Start → Send an Envelope" and uploads the offer letter. It asks, "What's the candidate's full name and email address?" and adds the candidate as Signer, with the user as CC if requested.

For the example's made-up hire, the subject line is `Offer of Employment — Senior Product Manager at [Company Name]`. Claude places Signature and Date Signed fields on the acceptance line, then saves the envelope as a draft without sending it.